`span.outcome_evaluation_end` closes an evaluation cycle in Claude Managed Agents (beta). It fires after the grader has scored one iteration against the outcome's rubric, or when the session is interrupted while an outcome is active. An example payload:

```json
{
  "type": "span.outcome_evaluation_end",
  "id": "sevt_01jkl...",
  "outcome_evaluation_start_id": "sevt_01def...",
  "outcome_id": "outc_01a...",
  "result": "satisfied",
  "explanation": "All 12 criteria met: ...",
  "iteration": 0,
  "usage": {
    "input_tokens": 2400,
    "output_tokens": 350,
    "cache_creation_input_tokens": 0,
    "cache_read_input_tokens": 1800
  },
  "processed_at": "2026-03-25T14:03:00Z"
}
```

The `result` field indicates what happens next.